**Q: I'm pretty new to Claude Code. If I run `claude mcp add --web`, the whole thing finishes in the terminal and I never have to leave it, right?**

A: Not quite. The command starts in the terminal, but the last step happens on claude.ai. After you run `claude mcp add --web` with a name and the remote MCP server's https:// address, Claude Code usually opens claude.ai in your browser so you can finish adding the connector there. In other cases it prints a link for you to follow instead. The connector is the remote MCP server as added to your claude.ai account. This flow was announced in the claude.com changelog on Dec 3, 2026, for paid plans.